**Q: My parser reads Claude's text block straight into a JSON loader. With thinking on and an output format set, will reasoning leak in and break it?**

It won't. `output_config.format` works together with thinking in the Claude API, and the text block contains only the JSON. Because that block has no room for working notes, thinking is where Claude figures out the answer before writing it. Point your parser at the text block and skip the thinking blocks.

Whether those thinking blocks carry readable text is controlled separately by `thinking.display`: `"summarized"` fills them with summary text, and `"omitted"` leaves them empty.